**Claude says it made my skill, but I have no idea what's in it. Is it a black box now?**

It isn't. A skill is a set of written instructions that Claude opens when a job matches it, and you can ask to read those instructions. In the same chat where Claude made the skill, send a request like this:

```
Show me a diagram of the skill where I can see the instructions written as markdown.
```

Look over what Claude shows you, then give it any feedback that would improve the skill. For an editing skill, you might check whether the instructions match the rules that you and Claude agreed on.